`@tool` is the Agent SDK's Python decorator for defining a tool, and it takes three arguments in order. The first is the tool's name. The second is a description, which guides the model. The third is the schema for the tool's inputs, written with Python types. This example comes from Anthropic's agent-sdk-workshop:

```python
@tool(
    "send_slack_message",
    "Send a message to a Slack channel. Use for notifications and alerts. "
    "Returns confirmation, does not wait for replies.",
    {"channel": str, "message": str},
)
```